Nkechi, the founder of a small recruiting firm, has an investor call tomorrow and expects to be asked how much business is in progress, how far along it is and who is handling it. Her deals are tracked in ActiveCampaign.

The Windsor.ai for CRM plugin in the Claude marketplace includes a slash command that produces this view:

```
/pipeline-report
```

The result is a pipeline report from the customer relationship management (CRM) system by stage, value and owner. The pipeline is the set of deals in progress, so value answers the investor's "how much", stage answers "how far along" and owner answers "who". The command draws from HubSpot, Salesforce, Pipedrive, GoHighLevel, Zoho or ActiveCampaign, which means Nkechi's system is one of the six it supports.